Editing directly, presenting straight from Claude, and downloading as PowerPoint or PDF are the options Anthropic listed for work made with two tools it released on September 16, 2026. The tool for presentations is Claude Slides, where Claude drafts the slides on request. The tool for written work is Claude Docs, where the user and Claude write the document jointly. Each launched as a beta on paid plans.